## Argument validation and input requests in file tools

Argument validation for an MCP tool that moves files with Claude is the server's job: check each call's arguments in the server's own code, using a validator that accepts `x-mcp-file`, the keyword that marks a file argument. A second design rule concerns input requests, which are questions to the user. A tool that moves a file shouldn't return one. An upload request should likewise leave `inputRequests` out, since Claude refuses one that also asks for other input. Both rules apply to the experimental `io.modelcontextprotocol/files` extension.